**Q: Even in `bypassPermissions` mode, Claude Code refuses to edit my settings file. I was sure that mode allowed every write. What could be stopping it?**

Check whether the setting `permissions.blockWritesOutsideWorkingDirectories` is on. While it is, Claude Code refuses writes to settings files made through the `Write`, `Edit`, and `NotebookEdit` tools, and it does so in every permission mode.

Your expectation matches the usual rule for protected paths, the locations holding repository state and Claude's own configuration. Writes to them are normally prompted in `default` and `acceptEdits`, routed to the classifier in `auto`, denied in `dontAsk`, and allowed in `bypassPermissions`. With this setting on, writes to settings files through those three tools are refused whichever mode you're in, so switching modes won't get the edit through.